**Why a long test run ends at ten minutes**

A slow integration suite keeps getting cut off for Hana, a backend developer. Claude starts the tests from a script it wrote, says nothing for a long while, and the run ends before the suite is done.

Hana has Code Mode on, the experimental Claude Code feature in which Claude writes JavaScript that makes tool calls. During a long build or test, Claude either waits for the code or lets it continue in the background. When Claude waits, it answers only after the code finishes, and the code stops after ten minutes.

In Manual and `acceptEdits` permission modes, time that Hana spends at a tool's permission prompt doesn't count toward those ten minutes. Before v2.1.328, that time counted. For a suite that needs longer, she can start her session in auto or `bypassPermissions` mode, which allows background code for up to two hours.